The `POST /webhook` handler in the Zoom plugin's production webhook server example (anthropics/knowledge-work-plugins) runs its checks in a fixed order. It first answers CRC (Challenge-Response Check) validation, the request Zoom sends to validate a webhook URL, when the event is `endpoint.url_validation`. For other events it verifies the signature and replies 401 Unauthorized on failure. A `try`/`catch` around the handler body turns any thrown error into 500 Internal Server Error.

```javascript
    // CRC validation
    if (event === 'endpoint.url_validation') {
      return handleCRC(req, res);
    }

    // Verify signature
    if (!verifySignature(req)) {
      console.error('Signature verification failed');
      return res.status(401).send('Unauthorized');
    }
```